The username and password in a database connection string each have a startup rule once self-hosted Claude Managed Agents is upgraded from any release. The username can't contain `:`. The password may appear only after the username in a URL, in the `password` key, or in `PGPASSWORD`. Don't put `password=` inside another value. The server starts only if every string in your database settings follows these rules.